**Troubleshooting: `httpx` objects stop working with `anthropic` 1.0 and later**

**Symptom.** A Python application that calls the Claude API moves to version 1.0 or later of the `anthropic` package. Client setup that hands the SDK an object from the `httpx` library is now rejected, or the failure shows up later, when a request is made. Code like this is affected:

```python
import anthropic
import httpx

client = anthropic.Anthropic(
    timeout=httpx.Timeout(60.0, read=5.0, write=10.0, connect=2.0),
)
```

**Cause.** Starting with 1.0, the SDK's underlying HTTP library is `httpx2`, a different package from `httpx`. Objects from the `httpx` package do not work with it. That covers `httpx.Timeout`, `httpx.Client`, transports and limits.

**Fix for timeouts.** Use the class that the SDK exposes. `anthropic.Timeout` is `httpx2.Timeout`, so no HTTP library import is needed for granular timeouts:

```python
import anthropic

client = anthropic.Anthropic(
    timeout=anthropic.Timeout(60.0, read=5.0, write=10.0, connect=2.0),
)
```

**Fix when you import the HTTP library yourself.** Change the import so that the name `httpx` refers to the new package:

```python
import httpx2 as httpx
```

With that alias, the `httpx.Timeout(...)` expression in the failing example builds an `httpx2` object.

**Larger codebases.** For a project with more code from the `httpx` era, consult the v1 migration guide in the `anthropic-sdk-python` repository on GitHub, or use the `/claude-api upgrade python` command. Both cover this upgrade.